**Where do I find the keyboard shortcuts in the Claude Code desktop app, and how can I check how much context I've used?**

Press ⌘ + / (or Ctrl + /) to see the full list of shortcuts. The April 2026 redesign of the Claude Code desktop app added new keyboard shortcuts that cover switching between sessions, spawning sessions and navigation. For the second question, the redesign added a usage button. It shows two things at a glance: your context window and your session usage.